First the job is put into words, next the agent is configured, after that its sandbox is defined, and last comes a run. Claude Managed Agents onboarding keeps to this order whether the user goes through the Console quickstart or the `/claude-api managed-agents-onboard` interview. Each of the stages has a short name, and written as an arc they read: describe -> agent -> environment -> session.